**Is there some way to work with my Cognito Forms stuff from inside Claude, or do I have to keep switching tabs?**

There is a plugin for that. Cognito Forms is listed in the Claude marketplace at claude.com/marketplace/plugins/cognito-forms, under the tagline "Create forms, analyze submissions, and download files". The listing says the plugin lets you create forms and manage your form data without leaving Claude, so building a form and looking through its submissions can both happen there. The page has an "Add to Claude" button for adding it. Two conditions apply: it is available on Pro, Team, and Enterprise plans, and setting up the connector requires Administrator access in your Cognito Forms organization.